**We set a one-hour expiry by mistake on files we need all week. Is there an update call?**

*A typo in our Java config sent `expiresInSeconds(3600L)` to the Claude Files API. I expected to patch the metadata and move on.*

You can't patch it. The expiry set with `expiresInSeconds` is fixed at upload and can't be changed later. Once the hour is over, any message that references one of those files fails, so the mistake will surface as failed requests.

Upload the documents again with a suitable value, such as `.expiresInSeconds(604800L)` for seven days, and use the IDs from those uploads in your messages. The accepted range is 3,600 to 7,776,000 whole seconds, counted from the upload. In Java, use `client.files()` without a beta header on SDK 2.56.0 or later. Expiry doesn't guarantee deletion of the earlier files.